A script that runs `claude -p` can have a tool call refused by Claude Code even though the same call only needs a confirmation when a developer is at the terminal. The difference is that the script has no one present to answer. For developers signed in to an organization, this behavior comes from an entry set to `ask` in the **Built-in tool policy**, which an admin edits on the **Capabilities** page of the Enterprise Admin Console.